`/legal-clinic:build-guide`, a skill in Anthropic's legal-clinic plugin, saves the supervisor's practice-area guide at this path:

```
~/.claude/plugins/config/claude-for-legal/legal-clinic/guides/<practice-area>.md
```

If the `guides/` directory does not exist yet, the skill creates it. The file is plain markdown, so the supervising attorney can open it and edit it by hand at any time, which is the suggested route for quick changes to how the student-facing skills are configured.